The Claude Admin API's beta sign_out endpoint, `POST /v1/organizations/users/{user_id}/sign_out`, does not change who belongs to a Claude Enterprise organization. A member signed out through it remains a member. According to Anthropic's changelog entry of Nov 5, 2026, that person can sign in to Claude again right away.